**`list_bank_accounts` and `get_organization` in Zoho Books**

`list_bank_accounts` gives the cash position for a Zoho Books business in the report-builder skill of Anthropic's Small Business plugin, through `current_balance` for each active account. No bank-transaction feed exists; the tool returns balances with an `uncategorized_transactions` count per account. `get_organization` returns the organisation record, which supplies these fields:

```
country_code
currency_code
fiscal_year_start_month
```

With them, period references resolve against the business's year end.